**The Enterprise Admin Console does not test MCP connections**

The Enterprise Admin Console lets administrators add managed MCP servers for Claude Desktop, but it has no connection test for them. The administrator should therefore try each server personally before announcing it. That means signing in to Claude Desktop as a member of the organization and then signing in to the server. If the entry's **OAuth** setting doesn't match the server, the sign-in fails.